**Q: What's the difference between a Claude Code skill with `context: fork` and a subagent with a `skills` field? They sound like the same thing.**

They combine skills and subagents in opposite directions.

| Approach | System prompt | Task | Also loads |
| :- | :- | :- | :- |
| Skill with `context: fork` | From the agent type | SKILL.md content | CLAUDE.md, per the agent's startup context |
| Subagent with `skills` field | Subagent's markdown body | Claude's delegation message | Preloaded skills plus CLAUDE.md, per the subagent's startup context |

With `context: fork`, you write the task in the skill and pick an agent type to execute it. With the `skills` field, you define a custom subagent that uses skills as reference material, and the task comes from Claude when it delegates.